`/campaign-report` and `/compare-channels` are two reporting commands in Windsor.ai for Social Ads, a plugin in the Claude marketplace. The first produces a campaign performance report across every connected paid social account. The second compares social ad platforms on spend, conversions, cost per conversion and ROAS (return on ad spend), setting this period against the previous one.

```
/campaign-report
/compare-channels
```